To describe a Model Context Protocol (MCP) server in a standard way for the MCP Registry, four kinds of information need a shared format: who the server is, which packages it comes in, how it is configured at runtime, and what capabilities it has. The schema holding them is `server.json`. Because Server Card, a format owned by the Server Card Working Group, should remain a coherent subset of it, the Registry Working Group works on the schema in coordination with that group.